**What should the ticket to our AWS team contain?**

*I handle the Claude Console and someone else owns AWS. What do they need to build before I can connect S3 storage for Enterprise Frontier Safeguards?*

List three items, all done in your own cloud account, in this order:

1. Update the cloud organization's policies so that select external accounts are allowed access.
2. Create the bucket along with its encryption key.
3. Create the roles through which Anthropic gets access to the bucket.

These are the groundwork for customer-owned storage, the part of Enterprise Frontier Safeguards (EFS, in beta) that keeps a workspace's Sealed Safety Data in your Amazon S3 bucket. With all three in place, you connect the bucket in the Claude Console and test the setup.